A legal technology manager is writing a short internal guide and needs the exact inventory of what Claude can call once lawyers connect their timekeeping system. The firm runs PointOne, an AI-powered timekeeping and billing-compliance platform for law firms. The PointOne connector for Claude provides 16 tools, the named operations that Claude uses in the signed-in user's workspace:

```
create_time_entries
delete_time_entry
get_active_timer
get_compliance_results
get_time_summary
get_user_info
list_codes
list_compliance_results
list_time_entries
list_timekeepers
release_time_entries
search_clients_matters
search_rules
start_timer
stop_timer
update_time_entry
```

She copies all 16 names into the guide as written. Beneath them she adds the condition that covers the entire list: every action remains subject to the user's permissions, firm settings, ownership restrictions, and ethical walls.